**I assumed design systems in Claude were Enterprise-only. I'm on Pro. Am I out of luck?**

You're covered. Design systems, the feature that teaches Claude your brand's colors, type and components, are in beta on five plans: Pro, Max, Ultra, Team and Enterprise. The Free plan is the one that doesn't have them. Team and Enterprise come with an extra condition. On those plans, owners control the Design systems template under Organization settings > Artifacts, and on Enterprise it starts switched off. On Pro, you can begin by opening the + menu in the message box of any conversation, choosing Design system, and then choosing New design system.